**Omitted `configs` entries on Amazon Bedrock**

A `configs` entry (`Configs` in C# and Go) carries settings for one tool in a toolset. If you send a toolset and leave an entry out, Claude Managed Agents on Amazon Bedrock (beta) drops that entry. Its tool then follows the toolset's settings. This covers the permission policy, which governs whether calls wait for approval, and it also covers whether the tool is enabled. A tool that the dropped entry had disabled can therefore become enabled.